**Is it right that Michael Carpenter at Twilio ranks CLAUDE.md above his other tooling because it's always loaded?**

Yes. Carpenter, Director of Product on Twilio's Programmable Voice team, said "CLAUDE.md is your most powerful tool because it loads into context every session." CLAUDE.md is the project file where he writes instructions for Claude Code, and in his words, "Every instruction there applies everywhere, automatically." He made the point while explaining why prompt quality mattered more than infrastructure on the Feature Factory, the self-learning development system he built solo with Claude Code. His broader argument was that agent mistakes are almost always fixed by communicating better instead of building more.